**Finding the review cases that involve one user profile**

To see which compliance review cases include a flagged message from a particular user profile, filter the Claude API's beta List Review Cases endpoint by that profile's ID. Expect cases shared with other profiles to appear too. A case drops out of the results when the profile ID on its messages becomes null, and an ID that corresponds to no case within reach yields an empty result. The parameter is `user_profile_id`:

```bash
curl -G https://api.anthropic.com/v1/compliance/review/cases \
    --data-urlencode "user_profile_id=$PROFILE_ID" \
    -H 'anthropic-version: 2026-10-21' \
    -H "Authorization: Bearer $ANTHROPIC_API_KEY"
```